**Q: My habit in Claude Code is to run `/output-style` halfway through a session to switch styles. A coworker says that's outdated. Is it?**

Your coworker has a point. Claude Code 2.1.73 (March 11, 2026) deprecated the `/output-style` command and directed users to `/config` instead:

```
/config
```

The command wasn't the only thing that changed. That release also fixed the output style at session start, which rules out the habit of switching halfway through. The stated reason was better prompt caching. Under that behavior, you choose the style in `/config` before starting the session in which you want it to apply.